Dx Devextreme is a plugin in the Claude marketplace. Its maker is DevExpress, and the marketplace files it under two categories, Engineering and Code. The plugin's developer tier is Verified. In the Claude marketplace, Verified plugins come from developers whose identity Anthropic has verified, so the label is a statement about who built Dx Devextreme. The plugin's contents are DevExtreme skills for Angular, React, Vue, jQuery and ASP.NET Core Controls.